# Portable paths in Claude Code plugins

A Claude Code plugin cannot assume where it will be installed. Its location depends on the installation method (marketplace, local or npm), on operating system conventions and on the user's preferences. For this reason the plugin-structure skill, which belongs to Anthropic's plugin-dev plugin, tells authors to use the environment variable `${CLAUDE_PLUGIN_ROOT}` for every reference from one part of a plugin to another. That covers hook command paths, MCP server command arguments, script execution references and resource file paths.

Three path styles are ruled out. The skill says never to use hardcoded absolute paths such as `/Users/name/plugins/...`, working-directory-relative paths such as `./scripts/...` in commands, or home directory shortcuts such as `~/plugins/...`.

The variable can appear in three settings. The first is manifest JSON fields for hooks and MCP servers:

```json
"command": "${CLAUDE_PLUGIN_ROOT}/scripts/tool.sh"
```

The second is component files, meaning the files that define commands, agents and skills:

```markdown
Reference scripts at: ${CLAUDE_PLUGIN_ROOT}/scripts/helper.py
```

The third is executed scripts, which receive it as an environment variable:

```bash
#!/bin/bash
# ${CLAUDE_PLUGIN_ROOT} available as environment variable
source "${CLAUDE_PLUGIN_ROOT}/lib/common.sh"
```

An MCP server definition shows the rule applied to arguments. In the skill's example, a server named under the `mcpServers` key has `"command": "node"`, locates its code with `"args": ["${CLAUDE_PLUGIN_ROOT}/servers/server.js"]`, and sets `"env": {"API_KEY": "${API_KEY}"}`.